Moving from the deployed ticket classifier to its evaluation counterpart in Anthropic's Python example leaves the model, token limit and effort setting untouched. In each, the token limit is 2048, effort is `low`, and the client comes from `anthropic.Anthropic()`. The model is Claude Haiku 5.5, which at `low` effort handles simple, high-volume requests such as classification. Its ID, `claude-haiku-5-5`, is kept in a constant called `DEFAULT_MODEL`.

```python
client = anthropic.Anthropic()
DEFAULT_MODEL = "claude-haiku-5-5"

# Shared arguments to client.messages.create(...):
#   model=DEFAULT_MODEL
#   max_tokens=2048
#   output_config={"effort": "low"}
```